**Delay in computer use setting changes**

Computer use settings on Claude Team and Enterprise plans may not take effect right away. Turning the beta feature off can take about an hour or longer, according to Anthropic, and so can changing the App access lists that block or allow apps. Until the change takes effect, Claude keeps the access it had. Computer use is the feature through which Claude takes screenshots and works in approved apps.